**Q: After every planning meeting I copy action items into tickets by hand. Can Claude Code do that out of the box if I give it my notes?**

It can do the job, but there is one prerequisite: your issue tracker needs to be added as a claude.ai connector or as an MCP (Model Context Protocol) server. With that in place, point Claude Code at the notes file and send this prompt from the Claude Code prompt library:

```
read @meeting-notes.md and write up the action items, then create a ticket in our issue tracker for each one, with acceptance criteria
```

The prompt has Claude Code read the notes, write up the action items, and create one ticket per item, each with acceptance criteria. Replace `@meeting-notes.md` with the name of your own notes file.